"Do I have to remember to turn this on every morning?" asks a freelance web developer who has just installed the Explanatory Output Style plugin from the Claude marketplace. He switches between several client projects, starts many sessions a week, and does not want one more step to forget.

He does not need to do anything further. Explanatory Output Style, which adds educational insights about a codebase to Claude's responses, is built as a session hook, meaning it is triggered by an event in the session. The plugin includes a hook named SessionStart, which runs when a session starts. Because the hook fires at that moment, the plugin activates automatically on each new session once it has been installed. Installing it is the only step; the next session he opens will have the educational insights active.